**Link compared with the Stripe connector**

Link and the Stripe connector are two separate things. Link is Stripe's digital wallet, and it pays for purchases that a user approves in Claude Duet, a research preview for Pro and Max plans in the US that needs a US payment method for Link. The Stripe connector lets Claude work inside a user's Stripe account, for example to check for unpaid invoices. Each is connected on its own, and either one can be used without the other.